`user_input`, an optional field of the `url_sources` object on the Claude Messages API web fetch tool, sets whether URLs that appear in user messages are fetchable. It takes exactly two shapes: `{"type": "all"}`, under which all user input contributes URLs, and `{"type": "none"}`, under which no user input does. Its sibling fields `client_tool_results` and `server_tool_results` also accept `only` and `except` lists of tool names, but `user_input` does not.

```json
{
  "type": "web_fetch_20260318",
  "name": "web_fetch",
  "url_sources": {
    "user_input": {"type": "none"}
  }
}
```